Marisol handles hiring, new-starter paperwork and review season on her own at a furniture design studio, and she wants one assistant setup that covers the whole people side of the business. Anthropic's HR Plugin is built for that job. It lives in the `human-resources` folder of the anthropics/knowledge-work-plugins GitHub repository and is a people operations plugin that helps with recruiting, onboarding, performance management, policy guidance and compensation analysis.

The plugin is designed primarily for Cowork, Anthropic's agentic desktop application, so that is the natural place for Marisol to use it. It also works in Claude Code, which would suit a colleague who already works there. According to its README, the plugin works with any HR team: it runs standalone on the input that a person gives it, and it does more once an HRIS, an ATS and other tools are connected.